**Q: Which OpenLens tools pull brand visibility data into Claude?**

OpenLens, a Claude marketplace plugin that measures a brand's appearance in AI-generated answers, lists these tools for retrieving visibility data:

- `get_mentions`
- `get_citations`
- `get_topic_visibility`
- `get_prompt_performance`
- `get_prompt_results`
- `get_attribute_breakdown`
- `get_engine_patterns`

All seven begin with the `get_` prefix. Going by their names, they cover mentions, citations, visibility by topic, prompt performance and prompt results, breakdowns by attribute, and engine patterns. The listing uses the word engines for the AI platforms OpenLens checks, which include ChatGPT, Grok and DeepSeek.